**Saving a round trip by attaching my finished result during a pause**

*I run `claude-opus-5-6` with async tools on the Messages API and like to minimize requests. A response paused (`pause_turn`) with a server tool call unfinished, and my background migration just ended. Why not send its result now?*

The risk is in how the result gets read. The API accepts that late result (the follow-up `tool_result` for a call you answered with `status: "running"`) alongside the paused response. Claude, however, might mistake it for text inside the other tool's output, tell the user about it, and wait. The same applies when the unfinished call is an MCP connector call.

Send the paused response back with no `user` message after it. Deliver the migration's result after the next response that isn't paused.